Restoring a database backup, one of the two ways to roll back self-hosted Claude Managed Agents, starts a waiting period for idle cleanup. That feature deletes `/workspace` files from sessions that have been idle for a set time, and after any restore it can delete files that you still need. Leave it off until your usual idle limit, such as 7 days, has passed since the restore. A deployment on 0.17.x or earlier must also wait for its next upgrade.